A private tutor has four requests from students in one evening: a numeric answer, a full proof, a check of someone's written argument, and a tidier version of a messy one. She wonders whether each will get the same heavy treatment. The math-olympiad skill, in Anthropic's anthropics/claude-plugins-official repository, chooses its approach by problem type. An AIME numeric answer uses best-of-N, meaning several attempts, settled by majority vote, with an answer check only. An olympiad proof (IMO, Putnam or USAMO) gets the full workflow with 5-pass adversarial verification, in which verifiers attack the proof. "Is this proof correct?" skips to verification, step 4, with adversarial plus spec-gaming checks. "Simplify this proof" skips to presentation, step 8.